After a weekend cleanup of old credentials, a gym's class-booking assistant stops answering. It calls the Claude API over raw HTTP, the code hasn't changed, and every request is now refused with status 401.

A 401 `authentication_error` from the Claude API points to the credential. Three basic causes are worth checking in turn:

- The request has no `x-api-key` or `Authorization` header.
- The API key's format is invalid.
- The API key has been revoked or deleted.

Given the cleanup, the third cause is the first suspect: the assistant may still hold a key that someone deleted. The developer should confirm that the credential header is present on outgoing requests, that the key was copied intact, and that the key is still active, replacing it if not. A 401 is not retryable, so repeating the call with the same key won't restore service.